A payroll startup has put up a public URL to hear when something goes wrong with its Anthropic organization. The on-call engineer notices that anyone who guesses the address could post a fake alert and page the team at 3 a.m. Her first idea is a password hidden in the query string.

Organization webhooks, a beta feature of the Claude API, already sign what they send. These webhooks carry events about an organization, such as an encryption key that stops working. Deliveries follow the Standard Webhooks specification, and each one includes three headers: `webhook-id`, `webhook-timestamp`, and `webhook-signature`.

Before trusting an event, her handler should verify the signature with the endpoint's signing secret, the `whsec_`-prefixed value returned when the endpoint was created or the secret was replaced. Any Standard Webhooks library can perform the check, so she doesn't have to write the verification logic herself.